A developer who wants one Zoom app to serve many customer accounts has to configure the app, call the Zoom API on behalf of each customer, and handle events customer by customer. The partner-built Zoom plugin in anthropics/knowledge-work-plugins assigns those jobs to three skills: app configuration to `general`, multi-tenant API calls to `zoom-rest-api`, and per-customer event handling to `webhooks`. The document that names this trio also treats multi-tenant design for the Zoom App Marketplace and the app review process. It is filed under the `general` skill's use cases and titled the Marketplace Publishing & ISV Guide.